Before deploying a document-summarizing service, a cloud administrator named Henrik needs to know which Claude models his team can choose from in a particular AWS region. So far he has relied on a list that a coworker pasted into a chat, with no note of which region it covered.

For Claude on Amazon Bedrock, the AWS CLI can answer directly:

```bash
aws bedrock list-foundation-models --region=<region> --by-provider anthropic --query "modelSummaries[*].modelId"
```

Henrik replaces `<region>` with the region he wants, such as `us-west-2`, and the command lists the Claude models available there. To compare two regions, he runs it once for each. The command is given in the evaluation log of the Claude Cookbook guide "Retrieval augmented generation", published July 2, 2024, which reflected the Claude documentation of that time.